**Q: workflow-hardening.yml failed on my PR to claude-code-action. What triggers that?**

In anthropics/claude-code-action, `.github/workflows/workflow-hardening.yml` looks at jobs that run the Claude Code action or mention `ANTHROPIC_FEDERATION_RULE_ID`. It fails when such a job lacks the egress-firewall runner (`runs-on: ubuntu-24.04-firewall`) or auto permission mode (`--permission-mode auto` in `claude_args`).

It also fails on problems with the network allow list, `.github/egress-firewall.yaml`: the list is missing, it is empty, it is not set to `mode: enforce`, or it names a host with `*`.

The check has a blind spot. A job that calls Claude in some other way is invisible to it, so the repository's CLAUDE.md says to check new workflows by hand too.